# Is the account linked right now? A quick lookup

What Anthropic's Verification Portal displays doesn't always make a cloud account's link state obvious. Find what you see in the table.

| What you see | Linked? | Next move |
| --- | --- | --- |
| **Waiting for verification** on the **Linked accounts** page | Not yet | Open the account and click **Continue verification**. |
| **Verification failed** on the same page | Not yet | Open the account and click **Retry verification**. |
| "Couldn't verify access" while linking | Not yet | Give the cloud a minute to apply the setup, then click **Try again**. |
| Azure subscription verified, followed by a linking message | No | Leave the Azure setup alone, since access was verified. |
| "Couldn't verify access" on refreshing a linked account | Yes | Grant the access again. |

Before verification succeeds, the attempt lives only in your browser, which is why fellow admins see the account as not linked.

The Azure row has a branch. If your own customers use Claude through your product, contact your account team and don't link again. If they don't, follow the specific message that the portal shows.

In the refresh row, the access might have been removed, set up in a way that the portal no longer accepts, or never set up. To restore it:

1. Click **Link account** on the **Linked accounts** page and enter the same account. A Google Cloud project takes its project ID, not the number listed on the page.
2. Run the setup that appears.
3. Click **I've granted access**, followed by **Verify**.